Imagine that your permission screen names one account, and by the time the person clicks allow, their browser session is logged in to a different one. Connecting at that point would give Claude an account that the person never saw. In connector sign-up with Claude, a Beta Service, the authorization server stops instead and either presents the login page or redisplays the screen for the account now logged in. It catches the mismatch by matching the session's account against the displayed account's ID, which travels in the allow form.